Two different things can hold up a climbing gym's front-desk agent. Sometimes it needs a manager's go-ahead before running a tool. At other times it needs the output of the gym's own "check locker availability" function. The developer wrote one generic reply for both cases and wonders what to name it.

Claude Managed Agents uses a separate event for each:

| Pending call | The client sends |
|---|---|
| A tool call whose `evaluated_permission` is `ask` | `user.tool_confirmation` |
| A custom tool's call (`agent.custom_tool_use`) | `user.custom_tool_result` |

The manager's decision therefore travels as `user.tool_confirmation`, and the locker data travels as `user.custom_tool_result`. The handler should branch on which kind of call is pending. An unresolved call leaves the session idle, and the event stream has no replay, so after a dropped connection reopen the stream, fetch `GET /v1/sessions/{id}/events` and dedupe by event ID.